Claude Design (visual work), Claude Slides (presentations) and Claude Docs (living rich-text documents) work together in one conversation. A user can ask for one deliverable from another, for example "turn this doc into a deck" or "make a one-pager from this deck." All three are paid-plan features and are available only when the user's plan has the design, deck and doc experiences turned on. On Team and Enterprise plans, the admin must have turned them on as well.